**Q: Need one field out of an `ant` response. Do I have to install `jq`?**

You don't. The Anthropic CLI (`ant`), the shell client for the Claude API, has a `--transform` flag that extracts fields from the response for you. The flag takes a GJSON path, an expression that names the part of a JSON document you want. Add `--transform` and the path to the `ant` command itself, and there is no second tool to pipe through. If you are porting scripts that ran `curl` followed by `jq`, write the extraction as a GJSON path, since that is the syntax `--transform` expects.